**Serving the Managed Agents MCP server from an address other than 127.0.0.1**

Listening on every interface was how the HTTP server of the old `cma-mcp` example in claude-cookbooks behaved. Its successor in Anthropic's claude-quickstarts repository, the Managed Agents MCP server in `mcp-server-typescript`, defaults to binding `127.0.0.1`. Serving it from somewhere else takes two steps. The address goes in `HOST`, and the public hostname has to be listed as well, because the server turns away requests carrying any other `Host` header. The variable for that hostname listing is `ALLOWED_HOSTS`.